**Following Claude Code with a screen reader**

A terminal layout can get between a screen reader user and an account of what Claude is doing. For those users, the Claude Code CLI (its command-line interface) offers plain-text rendering of the interface, so that they can keep track of Claude's work without that layout in the way. The feature is called screen reader mode, and it is opt-in, meaning that the user chooses to switch it on.